**`ok: false` and `impossible` on `Stop` and `SubagentStop`**

On the Claude Code events `Stop` and `SubagentStop`, a prompt hook (`type: "prompt"`) that returns `ok: false` has its reason fed back to Claude, and the turn continues. The optional `impossible` field changes this. The model sets `impossible: true` alongside `ok: false` when it judges that the condition can never be satisfied, and Claude Code then allows the stop and ends the turn. Agent hooks and all other events ignore `impossible`.

```json
{"ok": false, "reason": "Explanation for the decision", "impossible": true}
```